A case timeline can be incomplete in several ways, and counsel needs to see each of them. Some stretches of dates may contain no events at all. Certain events that should have left a documentary trace may be absent. A document source declared in the plugin's CLAUDE.md configuration may have been inaccessible during the particular run. These three categories are reported together under the heading Gaps in the working chronology, the default document written by `/chronology`, a skill in the litigation-legal plugin of Anthropic's claude-for-legal GitHub repository.